**The server name `salesforce` in Claude Desktop**

`salesforce` is the exact name that the managed MCP server entry for Salesforce must have. The Salesforce plugin defines an MCP server under that name. Claude Desktop pairs the admin's entry with the plugin's server by comparing names, then connects the server using the client ID that the admin entered. If the entry is missing, users who install the plugin receive its skills but not its Salesforce tools.